Two sisters both use Claude and both have ideas for improving Claude Cowork, the feature that carries out multi-step tasks. Nora, a novelist with a personal Max subscription, sends hers in seconds. Bea, a paralegal whose firm has a Team plan, searches the app and can't find where to submit anything.

The route for Cowork feedback depends on the plan. On Free, Pro, Max, and Ultra plans, people use the feedback button in the app, which is what Nora did. On Team and Enterprise plans, the app shows no feedback button, so nothing is broken on Bea's screen. She should take her suggestions to her organization admin or to her Anthropic Contact. Anthropic is iterating on Cowork based on feedback.